**Order and placeholders in tool result clearing**

`clear_tool_uses_20250919`, once activated, works through tool results from oldest to newer, in chronological order, and the Claude API does this automatically. A cleared result does not simply vanish from the prompt. In its place the API inserts placeholder text that lets Claude know the result was removed. This strategy is part of context editing, which is in beta and requires the `context-management-2025-06-27` header.